**Q: My support bot has a refund function registered with the Claude SDK tool runner. Claude only *suggests* the call and my code decides, right?**

**A:** No. The tool runner, the beta SDK helper that drives the tool-use loop for you, executes your function automatically whenever Claude requests it. If Claude asks for the refund tool, the refund code runs.

Treat every tool with side effects accordingly. Financial transactions, database modifications and outgoing email all belong in this group. Validate the inputs before acting on them, and hold destructive operations until a human approves. The recommended place for that approval is a manual loop, where you check inline before calling the function. If you stay on the tool runner, the gating method differs by SDK language.